# Ultracode: automatic workflow orchestration in Claude Code

A dynamic workflow is a script that Claude writes and a runtime executes to orchestrate many subagents. Workflows are offered on all paid plans (on Pro, after enabling them in `/config`), with Anthropic API access, and on Amazon Bedrock, Google Cloud's Agent Platform, and Microsoft Foundry. Ultracode is the Claude Code setting under which Claude plans a workflow for each substantive task without waiting for a request. It operates at whichever effort level the session runs at.

Four routes turn it on, and they differ in scope and side effects.

The first is the command `/effort ultracode`, typed at the Claude Code prompt. It lasts for the current session, and `/effort ultracode off` reverses it.

The second is the `/effort` slider. Pressing `Tab` flips the **Ultracode** toggle and `Enter` applies the change. The slider shows the toggle only when ultracode is available.

The third is a launch flag:

```text
claude --effort ultracode
```

This starts the session with ultracode already on and, in addition, sets the effort level to `xhigh`.

The fourth is the `ultracode` setting, which makes every session begin with ultracode on.

Claude Code treats enabling ultracode as an opt-in to large runs. For that reason three checks are suspended while it is on:

1. The `Large workflow` warning does not appear on a workflow run.
2. The session's concurrent subagent limit is not enforced for subagents that Claude spawns with the Agent tool.
3. In auto permission mode, the user is not asked to approve the first workflow launch.

A user who relies on any of these checks should leave ultracode off, or run `/effort ultracode off` before continuing.